Before a research lab adds anything new to its tools, its manager, Hannah, likes to know exactly what comes in the package. A graduate student has asked for a plugin to trim the lab's oversized instructions file for Claude, and Hannah wants to know what it contains and what that part does.

For Claude Md Composer, a plugin in the Claude marketplace, the answer is short. The "What's included" list shows a single item, a skill named `claude-md-composer`. According to its description, the skill audits, composes, and refactors CLAUDE.md files so they stay under the token budget. That purpose matches the student's complaint, since the lab's CLAUDE.md memory file has grown too large. Hannah can record the request as one plugin containing one skill with three jobs: audit, compose, and refactor.